**`WithRawResponse` and raw access in the Anthropic C# SDK**

`WithRawResponse` became supported in the Foundry client of the Anthropic C# SDK in version 12.2.0, released on 2026-01-14. That version added access to raw responses in the client generally, along with helper functions for raw messages and strong naming. Version 12.4.0 (2026-02-05) later added common response headers to the `HttpResponse` type.